**Decision guide: "Higher group limit" or "Lower group limit" on Claude Enterprise**

Organizations on a Claude Enterprise plan can attach a per-user monthly spend limit to a group. When one member sits in two or more groups that have limits, the Multi-group spend limit setting picks the winner. You set it with the dropdown labeled "Member limit from groups," found under Spending defaults.

**Choose "Lower group limit" when your large group is generous and some subgroups should be tighter.** An "All staff" group carries a broad limit, and smaller groups such as "Interns" carry stricter ones. An intern who is in both gets the stricter amount.

**Choose "Higher group limit" when your large group is cautious and some teams need more room.** "All staff" carries a conservative baseline, and a team such as "Data science" carries a bigger limit. A data scientist in both gets the bigger amount.

The question to ask is whether your smaller groups exist to restrict spending or to expand it.

This choice only matters at one point in how a limit is resolved. The system checks three things in order:

1. An individual limit, if the member has one, applies whatever groups they're in. The Higher/Lower choice plays no part.
2. Without an individual limit, the member's group limits are considered, and the Higher/Lower choice breaks the tie among several groups.
3. With neither an individual limit nor membership in a group that has a limit, the member has no spend limit.

A person you need to treat as an exception to either pattern can be given an individual limit, since it outranks every group limit.